**`otlpHeadersHelper`**

`otlpHeadersHelper` is one of the keys that Claude Desktop on third-party (3P) offers for sending a credential to the organization's OpenTelemetry collector. Its value is the full path of a script on the device. That script prints the headers as a JSON object, for example:

```json
{"Authorization":"Bearer <token>"}
```

The other key for sending a credential is `otlpAuthMode`.